**A wrong sign-in can look like a request to switch organizations**

A customer who is content with their current organization can still trigger a profile conflict in the Claude Platform OAuth linked billing beta, for example by signing in to an account that can't approve for it. Unlinking would halt billing for that customer, so the developer asks before acting. A customer who wants to change follows the move-to-another-organization procedure. Otherwise the connection stays, and an Admin or Billing role holder in the linked organization gives any needed approval using that profile. The error is `user_profile_already_linked`, with a description starting `This user profile already has an active connection`.